Recruiters paste messy job ads into a tool that turns them into structured listings. The developer must choose between streaming and a single response, and wants a backup model to cover refusals either way.

Server-side fallback on the Claude API (beta header `server-side-fallback-2026-07-01`) has two stops for structured outputs and strict tool use that exist only on streams. They apply when the requested model or a fallback model is later than Claude 5.5. In the first, the refusal cuts off a strict tool call. In the second, the request has a JSON output format and the stream has already delivered text. Either way, the tool receives the refusal and no further fallback attempt runs.

A non-streaming request avoids these two cases, although other schema-related stops apply with or without streaming. If the developer streams for a live preview, the interface needs a path for a refusal after partial output.